**Q: The ad-manager skill keeps ad body text really short, under 40 words or so. Have I got that right?**

Yes. The ad copy reference in the ad-manager skill of Anthropic's Small Business plugin sets the body at under 40 words on most placements, a placement being the spot where the ad appears, such as a feed or Stories. The stated reason is simple: "People are scrolling." Note the qualifier "most," since the limit is not given for every placement. One body in the skill's worked example, for an AC tune-up, shows the length: "If the answer is 'no idea,' it's time. USD 89, about an hour, and a straight answer on what shape it's in."